Snow reports change through the day, so the developer of a ski-trip planner wants Claude to skip any saved copy of a resort's page when it reads the web. The planner calls Claude in Microsoft Foundry through a deployment hosted on Azure.

Cache bypass is not available there. Azure-hosted deployments support only the basic versions of the two web tools, `web_search_20250305` for web search and `web_fetch_20250910` for web fetch. That rules out three capabilities: dynamic filtering, response inclusion, and cache bypass. Sending a later tool version to such a deployment returns `400 Bad Request`.

The developer has two choices. Staying on Azure hosting means using the basic versions and doing without those three capabilities. A Foundry deployment hosted on Anthropic accepts the later tool versions, and the application reaches it by sending that deployment's name in `model`.